Two couriers occasionally get assigned the same order in a food-delivery app. The backend developer can picture an agent team tackling the bug, but isn't sure who should edit the code, who should critique it, and who settles overlapping feedback.

The engineering pattern for Claude Managed Agents multiagent sessions (beta) assigns these roles clearly. The lead, on `claude-opus-5-6`, makes the code change itself. It sends the same brief to several read-only reviewer threads, which are isolated conversations spawned from one reviewer agent, and gives a test writer a self-contained brief. It then de-duplicates the findings, checks each against the code, and keeps the fix and the summary for itself. In the Python SDK, with `reviewer` and `test_writer` created earlier on `claude-sonnet-5-6`:

```python
lead = client.beta.agents.create(
    name="Engineering lead",
    model="claude-opus-5-6",
    system="Make the change yourself. Send the same brief to several Concurrency reviewer threads and a self-contained brief to Test writer. De-duplicate the findings, check each against the code, and keep the fix and summary for yourself. Start a workflow run when the work has many pieces.",
    tools=[{"type": "agent_toolset_20260401",
            "default_config": {"enabled": True, "permission_policy": {"type": "auto"}}}],
    multiagent={"type": "multiagent_20261001",
                "subagents": {"type": "enabled",
                              "predefined_agents": [reviewer.id, test_writer.id, {"type": "self"}]},
                "workflows": {"type": "enabled"}},
)
```

All threads share the container's filesystem, so a brief can simply point to file paths.